**One update call should be enough to put a live agent on human approval, shouldn't it? A colleague insists on reading it again afterward.**

Your colleague has the procedure right. For an existing agent in Claude Managed Agents on Amazon Bedrock (beta), the change begins with two steps:

1. Read the agent, then update it with `{"type": "always_ask"}` on the toolset and on each `configs` entry that shows another policy.
2. Read it back. If any entry still shows another policy, update the agent again with `{"type": "always_ask"}` on that entry.

The check matters because an entry's policy overrides its toolset's. Each update replaces the agent's `tools`, so both must resend everything you want to keep; otherwise a disabled tool can become enabled. Coordinators, session-start code and existing sessions need handling after these steps.